**Webhook, push and poll: selection conditions in MCP Events**

Webhook, push and poll are the three delivery modes of the MCP Events extension (SEP-3415, created 2026-10-05). Its non-normative client SDK guidance gives each one a condition and a trade-off.

- **Webhook** is chosen if the client has `WebhookConfig` set and the server lists the mode. It offers low latency and ties up no persistent connection.
- **Push** is chosen if the server lists it and the transport supports streaming, meaning stdio, or HTTP when webhook is not configured. Latency is low, but a connection must stay open.
- **Poll** needs no server state and no persistent connection.